**"Slack defaults" in Claude Tag**

"Slack defaults" means the organization-wide values for Claude in Slack, set in claude.ai. They form one of three levels that can supply a channel's setting; the workspace and the channel itself are the others. When the Claude Tag API (beta, Claude Enterprise only) reports origins in a channel's `sources` object, a value from this level has the type `slack_default`. The similar-looking type `default` is different: no level sets the value, so the built-in one is used.